Five tools in the Adaption plugin for Claude are for inspecting datasets on a user's Adaption account: `list_datasets`, `get_dataset`, `get_dataset_status`, `get_dataset_evaluation` and `get_dataset_export_links`. The last two correspond to plugin features for reviewing quality evaluations and for getting export links to a dataset.